Two colleagues at an airline crew-scheduling vendor each recorded a statement about a recommended Claude security setting on Tuesday. Only one record reached the company's log store. The sync script applies no filter to the Compliance API Activity Feed, and each run requests whatever was created after the newest timestamp it has seen.

Reading everything does not protect this design. The records are Security posture activities (`org_security_control_attestation_updated`), and any of them can become queryable later than the feed's usual 1-minute indexing lag, with a `created_at` already in the past. Once the script's advancing `created_at.gte` has moved beyond that moment, the late activity is never requested. A script that only moves forward from a cursor has the same gap.

The repair is overlapping reads of `GET /v1/compliance/activities`: a fixed 4-hour look-back on every run, a 15-day look-back once a day, and skipping each `id` already stored.